**Yesterday's quick replies are gone this morning**

Lucía, a front-end developer at a museum, uses Claude Code in her terminal through Google Cloud's Agent Platform. Yesterday she sped it up while adjusting gallery layouts, but today's new session is back to its usual pace.

She had turned on fast mode, which makes supported models up to 2.5x faster at a higher cost per token. On Agent Platform, `/fast` has to be run in each interactive session. Her terminal routine has two steps:

1. Run `/model` and select Opus 5.6 or Fable 5.2.
2. Run `/fast`.

If she runs `/fast` from a model without fast mode on Agent Platform, Claude Code switches her to one of those two models.

The model must run in the global region or the US or EU multi-region. Claude Code must be v2.1.322 or later for Fable 5.2 and v2.1.354 or later for Opus 5.6.